# Worked Example: A First Installation of Claude Code on a Mac

A developer with a macOS laptop wants to try Claude Code, Anthropic's agentic coding tool, on an existing project. She usually installs command-line tools through npm, and she finds that Claude Code has an npm package named `@anthropic-ai/claude-code`. The README of anthropics/claude-code shows a Node.js 18+ badge and this command:

```bash
npm install -g @anthropic-ai/claude-code
```

She does not run it. The same README marks npm installation as deprecated and advises using one of the recommended methods instead. For macOS, and equally for Linux, the recommended method is a script fetched with curl and piped to bash:

```bash
curl -fsSL https://claude.ai/install.sh | bash
```

With the installation finished, she moves in her terminal into the directory that holds her project. Launching Claude Code from there needs only the name of the command:

```bash
claude
```

Later in the day she has a question and wants to hear from other people who use the tool. For that she joins the Claude Developers Discord at https://anthropic.com/discord. It is a community that connects developers using Claude Code, and its members can get help, share feedback and discuss their projects there.

Her sequence had four parts: passing over the deprecated npm command, running the recommended install script, starting `claude` in the project directory, and turning to the Discord community for help.